**A token check that would break if you go back a release**

A verifying service that insists on a claim the old release never sends can't validate that release's agent tokens after a rollback of self-hosted Claude Managed Agents to 0.17.0 or earlier. The new release includes the claim and places it 15 seconds ahead of `iat` in time, that is, earlier, so `iat` remains the right starting point for a cap on token lifetime. The claim to avoid requiring until rollback is ruled out is `nbf`.